Because the Claude Message Batches API works asynchronously, a Python program waits for a batch to finish before collecting its results. The signal that processing is over is `batch.processing_status == "ended"`. Until that value appears, the program sleeps, for instance with `time.sleep(10)`, and asks again inside a `while True` loop that breaks on the match. Each fresh copy of the batch comes from `client.messages.batches.retrieve(batch.id)` in the Anthropic Python SDK.